An administrator at an insurance brokerage wants staff to ask Claude a question and have it build files in the same conversation. Looking at the list of capabilities, he assumes he must switch on everything with "Cowork" in its name first.

He doesn't need to. The feature he wants is Chat and Cowork unified, the admin name for the new unified Claude experience on Enterprise plans. It requires exactly two capabilities to be on for the organization:

1. Chat, since every conversation starts there.
2. Cloud code execution and file creation, since agentic work runs remotely.

Neither Cowork nor Cowork in the cloud has to be on, and the unified experience is meant to replace both over time. The exception concerns earlier Cowork tasks that ran on members' computers: Cowork should stay on while members still need them.